Product, Process, and Performance are three lenses used by the Description-Discernment loop in Claude Academy's Teaching AI Fluency course. Product refers to what is being created. Process refers to how the work is being approached. Performance refers to how the human and the AI are interacting. All three look at the same collaborative process, each from a different angle.